**I'm closing my books for the first time with Anthropic's Small Business plugin, and a few of my PayPal transactions are on hold. I assumed they'd just be counted with everything else this month. Is that right?**

No, held funds are kept apart. The settlements reference in the plugin's month-end-prep skill says to use only PayPal transactions whose `transaction_info.transaction_status` field is `S` (Success) or `P` (Pending). A transaction in status `F` means Funds on Hold, and the reference explains that such money has not been deposited yet. The instruction is to note those held transactions separately, because they will appear in next month's settlement.